What a token can do for a Claude API service account (a named non-human identity in an organization) is bounded by that account's roles, such as its `organization_role` of `developer` or `admin`. The limit holds for tokens carrying the `org:admin` scope: they are confined to the actions those roles permit. As for where to administer federation rules that hand out this scope, the Console is the place to manage rules granting `org:admin`.